**Get Bundle (Claude Tag)**

Get Bundle is an endpoint in the Claude Tag beta organization API that returns a single Bundle by its identifier. A Bundle can be attached to a Slack channel or a Slack workspace, and it carries Plugins, GitHub repositories, credentials and domains.

```
GET /v1/organizations/claude_tag/bundles/{bundle_id}
```

The response omits what the Bundle grants. Four other endpoints return that: Get Bundle Plugins for its Plugins, Get Bundle Repositories for its repositories, List Bundle Credentials for its credentials (without any secret), and List Bundle Domains for its domains.